**OpenTelemetry export in Claude Code**

OpenTelemetry export sends Claude Code metrics from each developer's machine to an observability stack that your organization runs. The result is per-user token counts, costs, and tool activity, and it works regardless of provider. It is one of three options for per-user cost attribution on Amazon Bedrock, Google Cloud's Agent Platform, and Microsoft Foundry, where Anthropic's analytics dashboards and the Claude Code Analytics API don't cover usage. The other two options are a self-hosted Claude apps gateway and an LLM gateway.